**Resuming a long task from a summary alone**

A long tool-using task can shed its history and still go on if a summary is written first. The Anthropic Python SDK automates this: past a token threshold, it adds a prompt asking Claude to summarize, receives the result inside `<summary></summary>` tags (which guide the model and are not parsed), wipes the earlier messages, and resumes with nothing but the summary. The November 24, 2025 Claude Cookbook tutorial documented this sequence as SDK-based automatic context compaction, set with the `compaction_control` parameter. On Opus 4.6, server-side compaction handles context management without SDK-level configuration and was the recommended option.